Ranking the product issues that drive the most support volume, after reading all of last quarter's tickets, is one task suggested for Claude on its marketplace. A second has Claude upload a CSV of lost deals and tag each deal with the reason the customer gave. A third sets competitor pricing pages against what customers say about price. These three requests are the example prompts in the listing for the Rippit plugin.